**Q: So my MCP server calls an upstream API on the user's behalf. The MCP client already sent me a token, and it seems simplest to reuse it for the upstream call. Is that allowed?**

That is token passthrough, and it is forbidden. Under the Model Context Protocol (MCP) authorization specification, version 2026-07-28, an MCP server MUST NOT pass through the token it received from the MCP client. When your server makes requests to upstream APIs, it may act as an OAuth client to them. The access token it presents upstream is a separate one, issued by the upstream authorization server. You end up handling two tokens: the inbound one, which must be intended for your MCP server, and the upstream one.